**Reusing an old thinking config with Claude Haiku 5.5 gives a 400**

*I have a helper that adds `thinking: { type: "enabled", budget_tokens: 2048 }` to every Claude API call. I assumed the Haiku line still needed it to think at all, yet Haiku 5.5 rejects the request.*

The helper is the problem. Claude Haiku 5.5 supports adaptive thinking only, and sending `budget_tokens` to it returns a 400 error. The `enabled` plus `budget_tokens` form belongs to older models.

Nothing needs switching on, since adaptive thinking is on by default for Claude Haiku 5.5. Have the helper skip the budget for this model. A TypeScript request without the field looks like this:

```typescript
const response = await client.messages.create({
  model: MODEL_ID, // Haiku 5.5
  max_tokens: 16000,
  messages: [{ role: "user", content: "What is 27 * 453?" }],
});
```